Four developers build Claude agents with four different wishes. The first wants users to read the reasoning, so that app shows a summary of the thinking. The second needs a status line during the time Claude is thinking and uses thinking titles. The third must hand users exact code before the task ends, and gives Claude a custom tool that sends a message. The fourth wants one status line per tool-call step and no reasoning on screen, which is the case for progress updates, shown through a beta display setting on the Messages API.